Uploading files by hand isn't necessary when the context already lives in a workplace tool that Claude can reach. On the Claude Enterprise plan, Claude can search existing emails, calendars, documents, and team communications and retrieve what is relevant from Slack, Microsoft 365, GitHub, Gmail, Google Calendar, and Google Drive. The links that make this possible are called connectors.